**`DefaultAzureCredential`: inputs, scope and destination on AKS**

`DefaultAzureCredential`, part of the Azure Identity client library, is the preferred way to obtain the Microsoft Entra token when an Azure Kubernetes Service (AKS) workload calling the Claude API already uses that library. Its inputs are the environment variables `AZURE_FEDERATED_TOKEN_FILE`, `AZURE_CLIENT_ID` and `AZURE_TENANT_ID`. The scope to request is `api://<APP_ID>/.default`, where `<APP_ID>` is the audience app registration's client ID. The library handles the Entra exchange, and the resulting token goes to the Anthropic SDK through `identity_token_provider` (Python name).